**Deciding between a meeting and a text reply in a Zoom chat bot**

To choose between scheduling a meeting and replying in text, the Zoom plugin's sample Team Chat bot (knowledge-work-plugins, Anthropic) tests one field of the parsed LLM reply:

```javascript
if (intent.type === 'create_meeting') {
  await handleCreateMeeting(toJid, accountId, intent);
} else {
  await sendTextMessage(toJid, accountId, llmResponse);
}
```

Here `llmResponse` is the result of `callClaude(cmd)` and `intent` is the result of `parseIntent(llmResponse)`. The values `toJid`, `cmd` and `accountId` are destructured from the webhook payload. All of this code sits in the case for the event named `bot_notification`.